Requests such as `events/list` and the other `events/*` methods should go only to MCP servers that have advertised MCP Events, so a client holds them back from any other server. On its own side, the client signals that it supports this Beta extension through the capabilities attached to each request, inside `params`:

```jsonc
"_meta": {
  "io.modelcontextprotocol/clientCapabilities": {
    "extensions": {
      "io.modelcontextprotocol/events": {},
    },
  },
}
```

The entry that makes the declaration is `io.modelcontextprotocol/events`, placed in `extensions`.